**Q: I'm new to the Claude Agent SDK. I'd like Claude to look over my repo and propose an approach before a big change. Which mode is that, and can my allow rules let edits slip past me?**

That's the `plan` permission mode: Claude explores the codebase and produces a plan. Choose it when you want a plan first, such as during code review or before a large change.

During planning, `AskUserQuestion` calls and most edits made with Claude's file tools outside protected paths reach your `canUseTool` approval callback, even when an allow rule matches. Those edits also reach the callback when a `PreToolUse` hook returns `allow`. In Python:

```python
options=ClaudeAgentOptions(
    permission_mode="plan",
)
```

In TypeScript, use `permissionMode: "plan"`.